The maintainer of a desktop assistant has working code for the moments when a connected server interrupts a task to ask the user something. She hears of a newer way to do this and pencils it in as an optional extra that can sit beside the old behavior.

That plan misreads Multi Round-Trip Requests, the mechanism in Model Context Protocol (MCP) proposal SEP-2322 (created 2026-02-03, status Final). A server-initiated request is one the server sends while handling a client's request, such as an elicitation request for more information during a tool call. SEP-2322 replaces the earlier approach to sending these requests, and it labels the replacement a breaking change. She should schedule it as migration work for her existing code. Since SEP-2322 omits protocol changes made after finalization, the current MCP specification and changelog define what to build.